A travel planner has Claude start a quick-finishing hotel search and a slow rail itinerary build. The hotels come back, Claude describes them to the traveler, and the response contains no tool call. The developer logs this as a bug, since the rail job is clearly unfinished.

It is expected behavior with async tools on the Claude Messages API, which let an application answer a slow call with `status: "running"` and send the outcome later. Claude can end its turn while such a call is running, for example to report on one call while another runs or to answer the user. The response has a `stop_reason` of `end_turn` and no tool call. That is a normal part of the conversation and not the end of the work. The rail call stays open, and the application sends its result in a new `user` message once it is ready.